**Rotating the encryption key material of a Claude API Workspace**

Fresh key material for a Workspace that uses a customer-managed encryption key (CMEK) comes from rotating the underlying key in your cloud KMS. Attaching a different key configuration to the Workspace is not an option, because an attached key stays attached and cannot be swapped. Before and after the rotation, the Workspace holds an identical value in `external_key_id`, the write-once parameter of the beta Create Workspace endpoint.